Analyzing a large dataset with AI so that every row gets read calls for somewhere to load the data, keep it and process it in bulk. On the Claude marketplace, the plugin offered for this purpose is Rippit. Adding it to Claude supplies a data platform where large datasets are loaded, stored and put through bulk AI analysis row by row.